**Working with a plugin's installation settings**

An organization plugin's installation settings are listed with GET /v1/organizations/plugins/{plugin_id}/installation_settings, which yields `SyncPageCursor[BetaPluginInstallationSetting]`. Appending `/{target}` addresses a single setting: a POST there yields a `BetaPluginInstallationSetting`, and a DELETE yields a `BetaDeletedPluginInstallationSetting`. Argument order follows that split in the Anthropic Python SDK, since listing takes `plugin_id` first, while the per-target calls take `target` first and need `plugin_id` as a keyword. The beta methods are `list`, `update` and `remove` on `client.beta.organization.plugins.installation_settings`.

```python
# client: an SDK client; params: request parameters
listed = client.beta.organization.plugins.installation_settings.list(plugin_id, **params)
removed = client.beta.organization.plugins.installation_settings.remove(
    target, plugin_id=plugin_id
)
```